**Q: New to this. Can't I just add `allowModsToOverrideDenyRules` to my project's settings file so my plugin wins over the deny rule?**

No. That option belongs to sec-default, the Claude Code mod that keeps installed plugins from loosening an organization's deny rules, and the mod reads it only from the managed source:

```
$.settings.read({ source: "policy" })
```

The same key in a person's settings, a project's settings, a local settings file or `--settings` is never consulted, so placing it there has no effect. An unreadable policy does not help either: when the policy cannot be read, all the rules keep holding. The option has to be set in your organization's managed settings.